**Showing members a different name for a new group**

To have the project sharing picker and similar in-product surfaces show something other than a group's actual name, a Claude Enterprise admin fills in the optional Display name. Skipping it means members see the Group name. The field belongs to the group creation form, which also takes the Group name, optional custom roles, optional Visibility settings, and members, with "Add all members" bringing in the whole organization. That form opens from "Add group" under Organization settings > Groups, and clicking "Add group" again completes it.